`stop_reason: "max_tokens"` on a result block from the Claude API advisor tool (beta) signals that the advisor model reached its output cap. The cap is the optional `max_tokens` field on the `advisor_20260301` tool definition, which bounds the advisor's thinking plus text per call. The executor, meaning the request's main model that asked for the guidance, is informed as well: a truncation note is appended to the advice it sees.